**What is `review_date`, and why is it sometimes missing?**

*`review_date` on Security posture attestation events in the Compliance API Activity Feed: is that the day somebody last reviewed the control? Half of mine don't have it.*

Despite the name, it is the attestation's end date. In an `org_security_control_attestation_updated` activity, `review_date` is the day the attestation is due to end, written as an ISO 8601 date and interpreted in UTC. It names a day, not a time of day. There are two reasons for it to be absent: the attestation was saved without an end date, or the attestation was cleared. Your parser should therefore treat the field as optional, and it should handle a `null` value exactly as it handles a missing key.